# Decision guide: monthly or annual billing for a Claude Team plan

A Claude Team plan can be billed monthly or annually. The two intervals follow the same logic and differ mainly in the length of the period that is paid for in advance.

| Question | Monthly plan | Annual plan |
|---|---|---|
| When is the main charge made? | At the beginning of each billing cycle | Up front, for the year |
| What period is a seat upgrade prorated over? | The days remaining in the cycle | The days left in the subscription year |
| What happens when a member is removed? | The seat can be assigned to someone else | The seat can be assigned to someone else |

**If you prefer to pay cycle by cycle,** monthly billing charges for the number of seats on the plan as each cycle begins.

**If you can pay for a year at once,** annual billing takes the payment at the start. A later upgrade from Standard to Premium is prorated, so it is priced only on the days that the subscription year still has left.

**If you expect staff turnover,** neither interval hands back money at the moment someone leaves. No immediate credit or refund follows a removal, whether it falls mid-cycle on a monthly plan or partway through an annual subscription. The freed seat can go to a replacement.

When comparing costs, use current figures for each seat type and billing interval, because Anthropic may change Team prices and plans at its discretion.